**Q: I'm researching a sector I barely know, and I have no idea what numbers Claude can even get. How should I sequence my prompts?**

Build incrementally: retrieve the data first, then analyze it. A typical sequence with Claude looks like this:

1. "First, retrieve Amazon's segment revenue for the last 8 quarters and show me what's available"
2. "Now calculate the growth rate for AWS specifically"
3. "Finally, compare AWS growth to Azure's growth over the same period"

Every step rests on the one before it. Seeing the retrieved data first helps you spot gaps before they affect conclusions, and it prevents wasted calculations on incomplete data. The method is particularly useful in your situation, where the companies or sector are unfamiliar and you may not know what data exists until you start.